An engineer at a freight company runs a Ruby agent that looks up shipments through tools. He wants long conversations condensed, but he worries that asking for a summary mid-turn will drop a lookup Claude has just requested.

In the Anthropic Ruby SDK's beta tool runner, `#compact_before_next_turn` only schedules compaction, the replacement of the messages with a summary. It needs `betas: ["compact-2026-09-04"]` on the runner. The current turn finishes first, including any tool calls, and a turn paused with `pause_turn` is resumed and finished too. The runner then requests a summary, replaces its messages with the compaction response the API returns, and carries on.

```ruby
runner.each_message do |message|
  runner.compact_before_next_turn if message.usage.input_tokens > 100_000
end
```

If the API returns no summary, the runner prints a warning and keeps the messages as they are.